**Destroying the five retained-data roles removes two more**

Running a Terraform destroy on the five roles for retained data also takes away the roles for transcripts and for review files. This applies to the seven-role Amazon S3 setup file for a customer-held bucket in Claude Platform's Enterprise Frontier Safeguards (EFS). The cause is a declared dependency:

```hcl
depends_on = [aws_s3_bucket_policy.retention, aws_iam_role.anthropic]
```

Here `aws_iam_role.anthropic` defines the five roles and `aws_s3_bucket_policy.retention` is the bucket policy. The line sits in a separate resource that produces `anthropic-efs-<role_digest>-transcripts` and `anthropic-efs-<role_digest>-review`, called `aws_iam_role.transcripts_and_review`.